The removal stage of a measured latency search for a Claude API workload takes the chosen results and removes each kept change once. A kept change is a latency change that made it into a selected result. Removing it shows its share of the improvement. This stage follows the selection of the two results and comes before their final re-run in a fresh pass.